A small startup is building a catalog of MCP servers for marketing teams. The founders want star ratings, a hand-picked shortlist and their own safety review before any server appears, and they aren't sure whether that duplicates the official source of server listings.

Their catalog is what the MCP Registry calls a downstream aggregator: a service, such as an MCP server marketplace, that consumes the registry's metadata. The MCP Registry, currently in preview, keeps that metadata deliberately unopinionated and delegates part of security scanning to aggregators, which can implement additional security checks, ratings or curation. The founders can pull new metadata through the MCP Registry API on a regular but infrequent basis, for example once per hour, then apply their review and ratings on top. Aggregators can add such checks, so users shouldn't assume every marketplace does.